**`/whiteboard` in Claude Code**

`/whiteboard [brief]` is a bundled Claude Code skill that makes a new whiteboard from your brief as a Claude Whiteboards artifact. It requires Claude Code v2.1.323 or later, a session where artifacts are available, and an account where the Whiteboards template is available. When your organization has that template off, the command doesn't appear, so ask an Owner to turn it on.

```
/whiteboard a service map of the checkout flow
```